**Where the jobs in the queue come from**

Dmitri, an operations engineer at an online furniture retailer, watches the queue of his self-hosted environment. A job appears even though nobody started a new session that morning, and he suspects a bug in his own tooling.

There is an ordinary explanation. In the Claude API's beta endpoints for self-hosted environments, each unit of work is a work item, represented by a `BetaSelfHostedWork` object. Work items get queued on two occasions: when a session is created, and when a long-dormant session receives new messages. A new message to an old, dormant session would account for what Dmitri saw.

The environment worker polls for work, which it then executes in a self-hosted sandbox. If Dmitri wants to note the cause on the item, Update Work Item (`POST /v1/environments/{environment_id}/work/{work_id}`) merges a key into its metadata.